A complete file and batch lockdown on Claude Platform on AWS denies nine IAM actions on a workspace. It applies when the workspace must never hold files or batches. The policy extends the two creation denials with seven more actions:

```json
{
  "Version": "2012-10-17",
  "Statement": [
    {
      "Effect": "Deny",
      "Action": [
        "aws-external-anthropic:CreateFile",
        "aws-external-anthropic:GetFile",
        "aws-external-anthropic:ListFiles",
        "aws-external-anthropic:DeleteFile",
        "aws-external-anthropic:CreateBatchInference",
        "aws-external-anthropic:GetBatchInference",
        "aws-external-anthropic:ListBatchInferences",
        "aws-external-anthropic:CancelBatchInference",
        "aws-external-anthropic:DeleteBatchInference"
      ],
      "Resource": "arn:aws:aws-external-anthropic:us-west-2:123456789012:workspace/wrkspc_01AbCdEf23GhIj"
    }
  ]
}
```

Being Deny-only, it grants nothing, so an Allow policy is still needed for inference.